# Decision guide: which limit applies to which tool in the Claude Messages API

Several entries in the `tools` array of `POST /v1/messages` have an optional `max_` field. The fields measure different things, and the right one depends on what is growing too large.

**File views are too long.** Choose `max_characters` on the text editor tool, and make sure the version is `text_editor_20250728`. The unit is characters, the minimum is 1, and an unspecified value means the full file is displayed on viewing. The earlier `text_editor_20250124` and `text_editor_20250429` versions have no such field in their definitions.

**A request runs too many searches.** Choose `max_uses` on `web_search_20250305`. It counts how many times the web search tool can be used in one API request, and it cannot be lower than 1.

**Fetched pages fill the context.** Choose `max_content_tokens` on `web_fetch_20250910`. The unit is tokens of web page text included in the context, again with a minimum of 1. Treat the number as approximate, and do not rely on it for PDFs or other binary content, which it does not cover.

```json
[
  {"type": "text_editor_20250728", "name": "str_replace_based_edit_tool", "max_characters": 5000},
  {"type": "web_search_20250305", "name": "web_search", "max_uses": 3},
  {"type": "web_fetch_20250910", "name": "web_fetch", "max_content_tokens": 8000}
]
```

One related default is worth checking while tuning web fetch. The entry above produces no citations for fetched documents, because `web_fetch_20250910` has citations disabled unless its optional `citations` field configures them.